When the end customer behind a Claude API user profile needs to reach the Verification Portal, a link can be generated that takes them there. The link is tied to one profile, whose ID is placed in the request path in the position marked `{user_profile_id}`:

```
POST /v1/user_profiles/{user_profile_id}/action_urls
```

This operation on the `action_urls` path of a user profile is named Create Action URL.